Anyone checking the license terms before building a custom GitHub Actions workflow on Claude Code will find that the MIT License covers the Claude Code Base Action project. The details are in the project's LICENSE file, according to the action's README. Workflow files call this action with the line `uses: anthropics/claude-code-base-action@beta`.